**My database stores positions as 0-to-1 fractions. I downscale images before calling Claude, so which width and height do I divide by?**

Divide by the width and height of the file you uploaded. The full-size original is the wrong divisor, and so are the padded dimensions (Claude extends images to a multiple of 28 pixels at the bottom and right). For a scan shrunk from 1075×1520 to 924×1307, that means x / 924 and y / 1307.

Do the division in your own code rather than requesting fractions from the model. State outright in the prompt that you want pixels, for example: "Return the click point for the Submit button as `[x, y]` in pixel coordinates." Those pixel values apply directly to the pre-resized image you sent, with no further mapping.